During an on-call shift, Darius has to look at one stored credential and then change it, without touching the others kept alongside it. His team keeps credentials in a vault, the container that the Claude API's beta Vaults API manages, and a single credential has its own path there.

That path holds two identifiers: `vault_id` for the vault and `credential_id` for the credential inside it.

```
GET  /v1/vaults/{vault_id}/credentials/{credential_id}    Retrieve a Credential
POST /v1/vaults/{vault_id}/credentials/{credential_id}    Update a Credential
```

GET retrieves the credential, and POST updates it. Darius fills in both identifiers, reads the credential with the first call, and sends his change with the second. The update uses POST on the identical path, so only the method differs.